To stop her fishing-charter booking assistant from waiting, Solveig wrote a tiny loop that said yes to every request for permission. The assistant runs both by day, when she is at her desk, and overnight, when she isn't.

That loop should go. In Claude Managed Agents (beta, `managed-agents-2026-04-01`), the waiting comes from the `auto` permission policy, under which a tool call can pause until it is approved. It is set in the `default_config` of the built-in `agent_toolset_20260401` entry when the agent is created with `POST /v1/agents`:

```json
{
  "type": "agent_toolset_20260401",
  "default_config": { "permission_policy": { "type": "auto" } },
  "configs": [
    { "name": "web_fetch", "enabled": false },
    { "name": "web_search", "enabled": false }
  ]
}
```

By day, Solveig can look at a paused call and decide on it herself. Overnight, with nobody watching the run, her code should answer `deny`. Answering `allow` to every paused call is never the right handling.